# Decision guide: handling caption requests with `quickdesign video subtitle`

The QuickDesign skill, published in the anthropics/claude-plugins-community repository, steers Claude when a user wants text on a generated video. Its tool is `quickdesign video subtitle`, which transcribes the real audio and burns styled captions into the file. Three kinds of request call for a specific decision.

**The user wants captions on a video generated with Seedance.** Claude should not ask the video model to draw them. The skill says that subtitles Seedance derives from a prompt hallucinate, with partial sentences, paraphrased words and wrong timing (the CLI's README lists Seedance 2.0 among its video models). Every Seedance prompt therefore includes `No subtitles, no captions, no on-screen text overlays`, as the rule file `no-music-no-subtitles.md` requires, and captions are added after generation.

**The user wants one word on screen at a time.** That look belongs to the `tiktok` preset, which shows 1 word per line. The `minimal` preset, meant for editorial, brand and professional work, shows 8. Pairing `--style minimal` with `--words-per-line 1` is something the skill warns against, because it defeats the purpose of the minimal style.

**The user names a typeface.** If it is a Google Font, such as Poppins, Inter or Bebas Neue, it can go straight into `--font`. If it is a custom font, Claude substitutes a similar Google Font, because fal, which hosts the subtitle endpoint, fetches fonts only from fonts.google.com.

This command applies a valid font override on top of a preset:

```bash
quickdesign video subtitle ./final.mp4 \
  --style tiktok \
  --font Poppins \
  --highlight-color cyan \
  --words-per-line 2 \
  -o ./final-custom.mp4 --wait
```